When Code Review in Claude Code reports issues on a pull request but the diff carries no inline review comments, some findings may have been delivered another way. Claude may have commented on an entire file, or it may have placed findings in the body of its review, beneath an **Additional findings** heading. Both the whole-file comments and the review body are in the same place in GitHub: the pull request's **Conversation** tab.